The head of a small security team wants answers from his company's vendor risk data, but he has no developer free to build an integration, and nobody on the team enjoys writing API calls by hand.

The Bitsight MCP server, the server behind the Bitsight plugin in the Claude marketplace, removes that step. It connects Claude to an organization's Bitsight data and to the full Bitsight API, and the user asks in plain language instead of building or coding anything.

Choosing the call is left to Claude. According to the Bitsight listing, Claude finds the right operation across 1,000+ endpoints. Those endpoints cover security ratings, findings, alerts, vendor portfolios, third-party risk, and threat intelligence, so the team lead can describe what he needs without first learning which endpoint holds it.